The setup procedure for Enterprise Frontier Safeguards (EFS, beta) on Claude Models on Google Cloud (Anthropic managed) has three parts:

1. Add cloud resources, namely your storage bucket and encryption key.
2. Turn on EFS for a workspace.
3. Check your setup.

You can't begin without `roles/claude.admin` on the Google Cloud project whose organization will use EFS, and that organization must also have access to EFS.